**Q: We have a couple of plants. Am I right that each gets a single dashboard that keeps being refreshed, not a new page every morning?**

That's right. The morning-plant-pulse skill in the Claude for Manufacturing plugin keeps one dashboard per site, titled "<Site>: Operations Command Center". A site called Fairview would get "Fairview: Operations Command Center". The first run creates the dashboard, and later runs update it in place. Its header carries two times in the form "Updated [timestamp] · data as of [timestamp]". The page below that header has two panels, one named Today and one named Trend.